An elevator maintenance firm wants a small badge on its intranet reading "passed / total" for the security controls of its Claude Enterprise organization. The developer searches the JSON for a score field and finds nothing.

The Compliance API Security posture response (`GET /v1/compliance/organizations/{organization_id}/security_posture`) has no score and no counts, overall or per group, so the client computes them from `controls`. To follow the Security posture page's summary line, count entries rated `passed` for the first number. For the total, take entries rated `passed`, `failed` or `not_attested`, and drop those whose `status` is `attestation_not_enabled`. Entries rated `descriptive` go in neither number.

```python
controls = posture["controls"]  # posture is the parsed JSON response
passed = sum(c["rating"] == "passed" for c in controls)
total = sum(
    c["rating"] in ("passed", "failed", "not_attested")
    and c["status"] != "attestation_not_enabled"
    for c in controls
)
```

The badge can still differ from the page, for example because the response omits some controls that the page counts.